**Q: I'm new to the Anthropic Python SDK. If I list a plugin's versions with `limit=50` and it has more than 50, do I have to write my own paging loop?**

You don't. With the Claude Enterprise Plugins API, iterating over the result of `client.organization.plugins.versions.list` fetches further pages automatically as the loop needs them:

```python
client = anthropic.Anthropic()

versions = client.organization.plugins.versions.list(
    "plugin_01Hq3vX8kZcN2mB7pR4tY9wL", limit=50
)

for version in versions:
    print(f"{version.id}: {version.manifest_version}")
```

The first argument is the plugin ID. Setting `limit=50` doesn't stop the loop at 50 items, since the SDK keeps requesting pages as you iterate. `limit` can be anywhere from 1 to 1,000. Versions arrive newest first, and the call needs an Enterprise Admin API key with the `read:plugins` scope.